Exit code 2 blocks a tool call and exit code 0 allows it when a `PreToolUse` hook's program runs under PowerShell on a Windows device with Claude Desktop on 3P. A `.ps1` script signals the result with its own `exit 2` or `exit 0`. For this to work without Git for Windows, the hook's command launches the program last, using the call operator as in `"command": "& \"C:\\path\\guard.exe\""`, and leaves stderr unredirected. The Claude Code hook also needs two fields set together: `"onFailure": "block"` and `"shell": "powershell"`.